Halfway through a multi-step insurance application, a customer gets stuck and cannot explain over the phone which question confuses him. The insurer's product designer wants to know how an agent could reach that exact form. The co-browsing guide in the partner-built Zoom plugin (anthropics/knowledge-work-plugins) describes a PIN-based flow for Zoom Cobrowse, in which a PIN code links the agent to the customer's browser.

The customer clicks "Get Help" on the form page, and a PIN is generated and displayed. He calls support and shares the PIN. The agent enters it, sees the customer's form, and uses an annotation to highlight the next field. The customer fills in the form himself with real-time guidance. Sensitive fields such as SSN and medical info stay masked from the agent. On the guide's sample page, the PIN arrives through the `pincode_updated` event.